**Post-incident review: undiscounted usage on Claude Platform on AWS**

*This review describes an illustrative scenario.*

**Summary.** A team that held an Amazon Bedrock private offer began load testing on Claude Platform on AWS before accepting a private offer for that platform. The testing was metered without a discount.

**How it was noticed.** AWS Cost Explorer displayed only aggregated Claude Consumption Units (CCUs), the unit in which AWS Marketplace invoices this platform. An engineer opened the Claude Console through the AWS Console, used its real-time breakdown to inspect the usage, and found that the CCU total matched standard rates.

**A false lead.** The team first looked for a reduced CCU price. That price never changes. Anthropic rates tokens in USD at standard per-model, per-feature rates, applies any negotiated discount, and then converts the remainder at $0.01 USD per CCU. The evidence of a discount is a smaller number of CCUs metered.

**Contributing factors.**
- Nobody spoke with the Anthropic or AWS account representative beforehand. Customers with an existing Bedrock private offer should make that contact before getting started, so that discounts are applied correctly.
- During sign-up on the Claude Platform on AWS service page, the AWS Console looks up any private offer tied to the account and prompts for acceptance in AWS Marketplace. Traffic started while acceptance was still pending.

**Recovery.** None was possible for the early usage, because discounts cannot be applied retroactively to usage incurred before acceptance.

**Action item.** Obtain offer terms from the Anthropic account representative and accept the offer before sending traffic.